Taking over, in the Claude SDK tool runner (beta), denies a tool call from the loop: you inspect the call in the yielded message, then send the assistant message and a `tool_result` for every call yourself. In TypeScript:

```typescript
runner.pushMessages({ role: "assistant", content: message.content }, { role: "user", content: toolResults })
```

If you push only the assistant turn, the tools still run. The technique stops the function in TypeScript, Java, PHP and Ruby, but not in Python or C#, and Go lacks it. Limit the number of turns whenever you use it.